An amateur astronomy app plans observing nights through a long conversation with an agent. Midway through, the developer wants to change which tools that conversation can use, and so far has been discarding it and starting over.

Claude Managed Agents has a call for this. A session (one stateful interaction with an agent) accepts new tools and MCP servers through `sessions.update()`. In the Python SDK, `tools` and `mcp_servers` are nested inside the `agent` argument:

```python
client.beta.sessions.update(
    session.id,
    agent={"tools": new_tools, "mcp_servers": new_mcp_servers},
)
```

Two conditions apply. The session must be `idle`, so a running one has to be interrupted first. Each array sent also replaces the existing one in full, so `new_tools` must list every tool to keep, along with the toolset's `default_config` and `configs` and each custom tool's `permission_policy`. Without those, the policy reverts to `always_allow` and the web tools come back on.